**Q: What does `openWorldHint` mean? I've got a memory tool in the Python Agent SDK and can't tell which value fits.**

For a memory tool, use `False`. In the Claude Agent SDK for Python, `openWorldHint` is a field of `ToolAnnotations`, the set of behavioral hints you pass as the `annotations` argument of `tool()`. A value of `True` says the tool interacts with external entities, with web search as the typical case. A value of `False` says the tool's domain is closed, and a memory tool is an example of that.

Because the default is `True`, a closed-domain tool has to set the field explicitly:

```python
from claude_agent_sdk import ToolAnnotations

hints = ToolAnnotations(openWorldHint=False)
```

Like the other annotation fields, it is optional, and clients shouldn't rely on it for security decisions.